**`cache_read_input_tokens` after moving the fourth breakpoint (Claude prompt caching)**

`cache_read_input_tokens` counts tokens read from the cache in the Claude Messages API. Consider a follow-up request in the four-breakpoint pattern that adds only a new user message and places the fourth `cache_control` breakpoint on that new final message. The field then covers tools, instructions, RAG (retrieval-augmented generation) documents and the previous conversation. The matching write count, `cache_creation_input_tokens`, is limited to the new conversation segment: the previous assistant turn together with the new user message.